A game studio's build bot compiles levels in jobs of varying length. The developer doesn't want the bot to pause for more than 15 minutes at a stretch, and she is about to write that limit into the prompt as prose.

The bot uses async tools on the Messages API (Claude Opus 4.8 and newer), in which a slow call is answered as running and Claude can call the wait tool to pause until a result arrives. That tool has a property for her limit: `max_wait_seconds`. It's optional, and it states the longest that a single wait can last. The value is an integer count of seconds, no lower than `1` and no higher than `86400`. Fifteen minutes is 900:

```json
{ "type": "wait_20261101", "name": "wait", "max_wait_seconds": 900 }
```

The API passes the value to Claude, and her application applies the limit.